Users of a fiction-writing assistant can go back and revise an earlier prompt. The app runs Claude Sonnet 5.5 with thinking type `"between_tools"`, and the developer needs a way to handle the reasoning saved after a revised turn.

The Claude API's prefix check tests whether the conversation before a replayed `thinking` block is unchanged. In `"between_tools"` mode, Claude Sonnet 5.5 returns a 400 if `block_binding` is sent, so the `drop_block` mode that discards failing blocks is unavailable.

Two approaches remain. The app can keep the history append-only, adding the revision as a new message. Alternatively, it can apply the edit and strip the thinking blocks from the edited turn on.

To check the result, the developer sends the beta header alone. On a request that gets no error, it still lists the blocks that failed the check as `thinking_mismatch_allowed`.